A generic 404 or 502 page is the wrong answer when checking a Zoom Meeting SDK app from the command line. The app page should be reachable and return HTML, which this call tests:

```bash
curl -sS -i "$MEETING_SDK_BASE_URL"
```

The signature endpoint should respond with JSON, which is tested at the `/api/signature` path:

```bash
curl -sS -i "$MEETING_SDK_BASE_URL/api/signature"
```

Both are the validation commands given in the Meeting SDK preflight runbook of the partner-built Zoom plugin, which sits in Anthropic's knowledge-work-plugins repository.